**`num_turns` in the hosted research agent's runs**

`num_turns` is the turn count that a Claude Agent SDK run reports in its closing result. In the Claude Cookbook notebook "Hosting your agent" (May 22, 2026, Python SDK, model `claude-sonnet-4-6`), the earlier requests that ran web searches each reported 3. The summary request sent after the container restart used no tools and reported 1, with 7,108 input tokens, 447 output tokens and a cost of about $0.028:

```
"num_turns": 1
"total_cost_usd": 0.028029
```